A nursing student is revising with Claude late one evening when a reply appears that she considers harmful. Her first instinct is to take a screenshot, paste it into a blank email, and then hunt for an address to send it to.

She can skip the hunt, because Claude includes a reporting tool that is reachable from the conversation itself. Clicking the "thumbs down" button on Claude's response begins the process of reporting that content to Anthropic. The student goes back to the reply that troubled her and clicks "thumbs down" on it. That click starts the reporting process. Anthropic provides this tool within Claude as part of its commitment to user safety across its products.